Plugins can show up in Claude Code without your having installed them from a marketplace. They are ones you enabled online or that your organization enabled for its members, fetched in the background at each signed-in start of a terminal session, or downloaded at the start of a Cowork session. The movement is in one direction only, so local installs through `claude plugin install` or `/plugin` remain local to the machine. The origin of these synced plugins is your claude.ai account.